At a small recruiting agency, the office manager assumed that letting Claude see the firm's HubSpot contacts meant lending it somebody's login. He was about to volunteer his own account and wondered whether a recruiter's would be a better choice.

Neither login is needed. With the HubSpot connector for Claude Tag, Claude connects to HubSpot using a credential of its own rather than one that belongs to a person. That credential is the token of a private app that an admin creates in HubSpot, with the read scopes the team needs.

The manager creates the private app, copies its token, and goes to **Organization settings > Claude Tag > Claude's connectors**. There he clicks **Add**, selects **HubSpot**, and pastes the token into **Claude's private app token**. Claude then uses that token, not an employee's account, to read pipeline, deal, and contact data in channels where the connector is on.